**Q: Do I have to write the table DDL by hand before using the Postgres session store example in the Claude Agent SDK for Python?**

No. The reference `PostgresSessionStore`, a `SessionStore` adapter that saves transcripts to Postgres, has a `create_schema()` method. It runs `CREATE TABLE IF NOT EXISTS`, so it's idempotent and can be called again once the table exists. Create an `asyncpg` pool, wrap it in the store, create the schema, then pass the store to `query()`:

```python
import asyncpg
from claude_agent_sdk import ClaudeAgentOptions, ResultMessage, query

from postgres_session_store import PostgresSessionStore

pool = await asyncpg.create_pool("postgresql://...")
store = PostgresSessionStore(pool=pool)
await store.create_schema()

async for message in query(
    prompt="Hello!",
    options=ClaudeAgentOptions(session_store=store),
):
    if isinstance(message, ResultMessage) and message.subtype == "success":
        print(message.result)
```

The module is your copy of unpackaged reference code.